**Credentials file method for Claude Desktop on 3P**

The credentials file method lets Claude Desktop on 3P (19.9903.0 or later) authenticate to Claude Models on Google Cloud (Anthropic managed), the Claude API that Anthropic operates and Google Cloud bills, with a Google credentials JSON file such as a service account key. Place the file at the same absolute path on each device. In the configuration window, set **Credential kind** to **Cloud vendor profile** and type that path into **GCP credentials file path**. A service account key is a long-lived secret: anyone able to read the file can act as that service account.